Agents built on the Claude API produce more than sentences for a reader: their responses can also contain tool use and extended thinking. Neither of those is left out when a response is delivered incrementally. Tool use deltas and extended thinking deltas arrive alongside text deltas, where a delta is one increment of the output. The feature that delivers them is streaming on the Messages API.